Preparing a conference talk, Dmitri finds that his bookmarks call the same team by two different labels. A February link says "IG" and a later one says "WG", and he has nearly put two separate bodies on his timeline slide.

Both labels refer to one body, the Skills Over MCP group, which works on how agent skills (rich, structured instructions for agent workflows) are discovered, distributed and consumed through the Model Context Protocol (MCP). It was formed as an Interest Group (IG) on 2026-02-01, the day its experimental repository was created. On 2026-04-16 it was converted from an Interest Group to a Working Group (WG). His slide needs a single line with two dates, February 1, 2026 for formation and April 16, 2026 for conversion, under the current name Skills Over MCP Working Group.